`build-report.mjs`, part of the hillclimb eval report tooling for Claude Platform, removes three fields before it writes `state.json` and `report.html`: `warnings`, `errors` and `trace_stats`. These top-level adapter diagnostics can carry absolute paths and filesystem error text, which is why neither output file holds them. The adapter's `load()` returns them in memory for the script to print, and the printing goes to stderr, only under `--check`.